**Design note: replaying assistant turns in a Claude tool-use loop (Python)**

Our agent resends each assistant turn to the Claude API while it works with tools. This note sets the rules for building those requests.

**Thinking blocks travel untouched.** Every block of type `thinking` or `redacted_thinking` is passed back exactly as the API delivered it. We do not prune a block because its `thinking` field is empty. Where history code selects blocks by type, the thinking types it retains must cover both names:

```python
THINKING_TYPES = ("thinking", "redacted_thinking")
```

**What a violation looks like.** A mismatch between the sent blocks and the originals can draw a 400 `invalid_request_error`. Its message begins with a location such as `messages.1.content.0`, then says that these blocks in the latest assistant message cannot be modified. We log the location because it identifies the block at fault.

**Two errors, two diagnoses.** An error saying that a block is bound to a different conversation comes from the prefix check, which is another failure altogether. We do not rely on `prefix_mismatch_behavior` for the modified-blocks error, since setting it might not clear that error.

**No prefill.** On Claude 4.6 and later models and on Claude Mythos Preview, a request whose last message is a prefilled assistant message gets a 400 `invalid_request_error`. Requests to those models therefore finish with a user message. For format control there are three replacements: system prompt instructions, `output_config.format`, or structured outputs where the model supports the feature.